**My agent framework throws errors with `claude-opus-5-6`, but my own code sets nothing unusual. Who's at fault?**

Suspect the framework's release. Some frameworks and gateways adapt requests according to the model ID. A release that doesn't recognize `claude-opus-5-6` can fail in two ways: it might reject the ID itself, or it might send settings that Claude Opus 5.6 rejects.

The second case fits your symptoms, since the offending setting would come from the layer in between. Settings that can draw a 400 error from Claude Opus 5.6 include `temperature`, `top_p`, `top_k`, and a `tool_choice` type other than `auto` or `none`. Confirm that the release you run recognizes the new ID.